A data engineer previews what her modernization tool reports and sees short labels paired with bare integers. She wants to decode them.

The telemetry of the Code Modernization plugin for Claude Code encodes everything as whole numbers. `pv` is the plugin version as major*10000 + minor*100 + patch. `pyv` is the python version as major*100 + minor, so 311 is 3.11. `goal` is 0 unknown, 1 understand, 2 uplift, 3 transform or 4 reimagine. `done` adds up a power-of-two value for each step that has left its file: preflight 1, assess 2, map 4, rules 8, reviewed 16, brief 32, approved 64, built 128, verified 256, signed 512, hardened 1024, report 2048, deltas 4096, baseline 8192, playbook 16384 and spec 32768. A `done` of 7 therefore means preflight, assess and map have left their files.